**High failure rate, breaker never tripped**

*Failures per minute is way up on our Inference hooks settings page, yet "Circuit breaker tripped" is blank. Is the breaker broken?*

The two fields measure different things, so that combination is possible. In Inference hooks (Claude Enterprise), **Failures per minute** is an average of webhook failures over the last 2 minutes, and it includes every failed call to your AI security server, the endpoint that returns allow or deny verdicts. Network and DNS errors are part of that number, but they never trip the circuit breaker, which stops enforcement after sustained failures attributable to your server. **Circuit breaker tripped** shows when the breaker last tripped, and it stays empty if it hasn't. Check the error types under **Recent errors** to see which kind you're getting.